The agent loop, tool execution, subagents, context management and other rich capabilities together form an agent harness, the machinery that API developers had been building themselves to turn Claude into an agent. Anthropic's own version of that harness was contained in a 2025 launch, where it made the product an effective agent. The product was Claude Code, an agentic coding tool through which Claude interacts directly with a developer's codebase.